**Entrypoint metrics and scoped marketplace removal in Claude Code**

To see a session's entrypoint in OpenTelemetry metrics, a Claude Code user opts in by setting `OTEL_METRICS_INCLUDE_ENTRYPOINT=true`, and the value is reported as the attribute `app.entrypoint`. That option came with release 2.1.152. The release also let a plugin marketplace be removed at the `user`, `project` or `local` scope, matching `marketplace add`, `install` and `uninstall`, by adding `--scope` to `claude plugin marketplace remove`.